**Which fields are shared by all records from `GET /v1/compliance/activities`, and which come and go?**

Each item in the `data` array of the Compliance API Activity Feed is an Activity object with six common top-level fields:

- `id`: a string that uniquely identifies the activity
- `created_at`: an RFC 3339 string giving the time it occurred
- `organization_id` and `organization_uuid`: strings that can be `null`
- `actor`: who or what performed the activity
- `type`: the kind of activity, for example `claude_chat_created`

Everything beyond those six depends on the activity type. A chat event can carry `claude_chat_id`, while a file event can carry `claude_file_id`, so check `type` before reaching for such fields.